Federal and state agencies gained general availability access to Claude's coding and agentic work capabilities on September 30, 2026, the date on which Anthropic announced the change. The announcement followed a public beta that had been running since July. The product that moved from beta to general availability was Claude for Government, which runs in a FedRAMP High authorized environment.